`client.Foo.New()` below is a made-up method on made-up `Foo` types, used to show one Anthropic Go SDK call carrying typed and undocumented parameters together. The `params` struct supplies `ID` and `Data.FirstName` through typed fields. `option.WithJSONSet()` then adds `data.last_name`, which is untyped, to the same JSON body by its sjson path.

```go
params := FooNewParams{
	ID: "id_xxxx",
	Data: FooNewParamsData{
		FirstName: anthropic.String("John"),
	},
}
client.Foo.New(context.Background(), params, option.WithJSONSet("data.last_name", "Doe"))
```